A startup's spreadsheet for its fantasy-sports advice agent adds the reasoning count on top of the output count. It also treats reasoning as something that appears once and is gone.

Both assumptions are wrong for the Claude API. Thinking tokens, reported in `usage.output_tokens_details.thinking_tokens`, are already included in `usage.output_tokens`, so adding the two counts them twice. In one run of an inventory agent on Claude Opus 5.5, a turn used 595 output tokens, and 99 of those were thinking. The total for that turn is 595, not 694. The next turn in the run had 733 output tokens, 148 of them for thinking.

Thinking also comes back. A tool loop returns each response whole in `messages`, and the thinking in it returns as input on later requests. The spreadsheet should show thinking as a share of output and allow for it in later input.